A `model_binding_mismatch` under preserved thinking on the Claude API means the conversation reached a model that cannot read its earlier thinking blocks. The remedy starts with sending identical `messages` to every model, omitting only `role: "system"` messages for a model that rejects them. What remains is a routing decision with two options. The developer can pin the conversation to the model that produced the thinking, or accept that turns served by the older model run without the newer reasoning.